**An unfinished tool call can look complete**

A `write_file` call interrupted halfway through `contents` typically still yields a well-formed object with both `path` and `contents` present. Looking at the object alone does not show that generation ended early. The evidence lies in why the Claude API response stopped: every reason other than a tool call can cut the `tool_use` block mid-input. For tools streamed with `eager_input_streaming`, where the server does not buffer the argument, the safeguard is to execute nothing unless `stop_reason` equals `"tool_use"`.